**PR Steward pushes commits to PRs. How do we make sure its changes still get reviewed before merging?**

Set up GitHub branch rules before turning PR Steward on. On the default branch, add a ruleset rule requiring a pull request with one approval or more. In the same rule, choose one of two options so a push needs fresh sign-off: dismiss stale approvals when new commits arrive, or require that the most recent push be approved.

Be aware that the approval doesn't have to come from a person. Claude's own review can satisfy it under a Claude Approvals policy that lets Claude approve, and so can an approval from a session running in a self-hosted environment.